A library systems administrator is writing an agent to update catalogue records through a web interface. She wants a concrete rule for when to clear old screen captures so that history shrinks without ruining reuse of cached input.

Anthropic describes a pattern it has tested, a cache-aware rolling buffer, in "Best practices for computer and browser use with Claude" (May 13, 2026). It has two settings, `keep_n` and `interval`. The agent keeps the most recent `keep_n` screenshots at full resolution. Once the total screenshot count exceeds `keep_n + interval`, the oldest `interval` screenshots are replaced with placeholders in a single pass. Between these pruning events the message array stays byte-identical across turns, so the prompt cache breakpoints keep hitting instead of being invalidated each turn.